**Can Claude do anything with Tableau beyond looking at what's already there? I'd like it to build workbooks too.**

The Tableau plugin in the Claude marketplace covers both looking and building. Its listing describes it this way: "Explore Tableau content and generate/modify Tableau workbooks through the hosted Tableau MCP server." That gives three kinds of work: browsing existing Tableau content, generating new Tableau workbooks, and changing workbooks that already exist. All three go through the hosted Tableau MCP server, which is the route the listing names for the plugin's access to Tableau. So the plugin is not limited to exploring content, since creating and editing workbooks are part of its stated purpose.